# Decision Guide: Which Terms Cover My Use of Claude?

Use these questions to work out where to look for the terms and data handling information that match your use of Claude.

**1. Is the product consumer or commercial?**

- Claude Free, Pro, Max or Ultra, or Claude Code used from an account on one of those plans: this is a consumer product. Its data handling is described separately, in Anthropic's privacy material for consumers.
- Claude for Work (the Team and Enterprise plans for organizations) or the Anthropic API: this is a commercial product. For a Claude for Work account, continue below.

**2. What governs a Claude for Work plan account?**

The agreement between Anthropic and your organization governs it. To learn what that agreement says, contact your organization's Primary Owner, the person designated to manage Work accounts.

**3. Do the Consumer Terms of Service apply?**

They do not apply to use of the Claude for Work plan where Anthropic acts as the data processor.

**4. Does Anthropic's Privacy Policy apply?**

The answer depends on the role Anthropic is playing.

| Anthropic's role | Privacy Policy |
|---|---|
| Data controller, in providing Claude services to your organization | Describes how Anthropic collects, uses and shares personal information |
| Data processor, for use of the Claude for Work plan | Does not apply |

A Team or Enterprise member who has read only the Consumer Terms of Service and the Privacy Policy has therefore not yet seen the agreement that governs the Work account. The Primary Owner is the route to its details.